A web developer at a public library hears from a patron that the event sign-up page is hard to use with only a keyboard. He wants to learn what else is wrong, how serious each problem is and how to fix it.

In the Design plugin from anthropics/knowledge-work-plugins, the `/accessibility` command audits WCAG compliance, color contrast, screen reader and keyboard navigation. He types:

```
/accessibility
```

He then shares a design or a URL. The command returns a WCAG 2.1 AA compliance report listing specific issues, their severity and remediation steps.

The audit works standalone from a description or screenshot. Two optional connections enhance it: the Figma MCP, which links the plugin to Figma, and analytics for real usage data.